**`ttl_hours` and silent refresh in Claude apps gateway**

`ttl_hours`, under `session` in `gateway.yaml`, sets the session lifetime for Claude apps gateway, the self-hosted gateway that signs Claude Code users in through a corporate identity provider (IdP).

```yaml
session:
  jwt_secret: ${GATEWAY_JWT_SECRET}
  ttl_hours: 1
```

Sessions refresh silently before `ttl_hours` expires. When a refresh fails after the user has been deprovisioned in the IdP, Claude Code prompts the developer to log in again.